To keep requests small, the developer of a competitor-tracking dashboard overwrites the last assistant message each time a long web search resumes. After a second resume, earlier findings vanish, and some requests fail with a 400.

On the Claude API, a turn that uses server tools such as web search might pause with `stop_reason: "pause_turn"`, possibly several times. Each continuation response holds only new content and does not repeat what earlier paused responses contained. A request that leaves out an earlier paused response loses that work and can return a 400 error.

The dashboard should append, keeping every paused response in `messages` in order. In Python, after two pauses, with `user_msg` as the original question and `first` and `second` as the paused responses:

```python
messages = [
    user_msg,
    {"role": "assistant", "content": first.content},
    {"role": "assistant", "content": second.content},
]
```